**Saving a file from an app with Claude's file transfers**

File transfers with connectors (beta) let Claude save a file that a connected app offers. To save one, ask Claude for it, for example, "Get the Q3 report from my Finance folder." Saving follows the permission you set for that connector tool. When the request is made in a chat, the file is saved to that chat. Claude can open it there, and you can open or download it from the chat.